**How do I tell which setting broke my new-channel request? I sent several at once to the Claude Tag API.**

Read `error.message`. When the API refuses a setting during the setup of a new Slack channel, it returns `400` with the code `slack_channel_set_up_settings_refused`, and the message follows the pattern `settings.{setting}: {reason}`. For example:

```text
settings.model: must be a model the organization is offered
```

Here the model setting is the one to fix. The channel itself stays set up, but nothing is stored, which includes the other settings you sent. Once the value is corrected, you can either change the channel's settings or send the setup request again. The Claude Tag API is a beta for Claude Enterprise organizations only.